A parallelization workflow is a pattern for building applications with Claude, and it has three steps. First, the application splits a single complex task into multiple specialized sub-tasks. Second, it runs those sub-tasks in parallel, meaning simultaneously rather than one after another. Third, it aggregates the results together in a final step. The user's task goes in at one end, fans out into several requests to Claude, and is brought back together by an aggregator at the other end.